The minimum cacheable prefix in Claude API prompt caching is the shortest prefix length that can be cached, and it is set per model. No single threshold applies across models. After any model change, re-check short prompts: one that cached before may no longer do so, and one that was too short before may now qualify.